To get a Ruby language server installed for use with Claude Code, the recommended method is to install it as a gem:

```bash
gem install ruby-lsp
```

This recommendation comes from the README of ruby-lsp, the plugin in Anthropic's claude-plugins-official GitHub repository that provides code intelligence and analysis for Ruby.